A fund analyst reading a broker's draft wants to check a margin figure, but the chart's attribution just says "Company data". That wording would fail the quality checklist in the initiating-coverage skill, from the equity-research plugin in Anthropic's anthropics/financial-services repository, which marks citations as critical and rejects generic "Company data". In an initiation report, every figure needs a specific source with document name and date, and every table needs a specific source with a document reference. Key statistics in the text need footnotes with sources. The report ends with a "Data Sources & References" page that lists all sources used, organized by category such as SEC Filings and Earnings Transcripts. Each entry has a date and, where applicable, a clickable hyperlink.